**A cluster with no upgrades lets its key lapse**

A team that installs self-hosted Claude Managed Agents on Kubernetes and then never runs Helm again will see the charts' environment key expire, because no automatic renewal exists. Find the date first:

```bash
kubectl -n cma describe secret cma-environment
```

Then schedule action for the final 60 days before that date, the only period in which a new key gets written to the Secret. The action that writes it is `helm upgrade` on the server chart, `cma-server`.